**Listing only the direct children of a memory path on Amazon Bedrock**

Sometimes one level of a memory store is enough. The List Memories endpoint of the Claude API beta on Amazon Bedrock can return just the direct children of `path_prefix`, with anything nested deeper collapsed into `memory_prefix` items. Pass `depth=1` to get this. No higher value is allowed. Leaving the optional `depth` query parameter out gives `0`, under which all memories beneath the prefix appear.